# How to prepare a coding agent's first run on self-hosted Claude Managed Agents

Suppose the agent works in a cloned repository, runs shell commands with `bash`, and calls an issue tracker through an MCP server on your internal network. Three checks catch problems that could otherwise go unexplained.

**1. Confirm that the repository arrived.** If it isn't in the sandbox, search the session for a `session.error` event. A failed clone emits one, and the cause it names is what you fix. With no event and a sandbox image that you build yourself, inspect the startup order: `cma-with-repositories`, the script that clones the session's repositories, must run before the worker, which is the process that runs tools.

**2. Confirm that the tracker's tools are present.** A session that can't reach an MCP server goes on without that server's tools. Because this tracker is inside your network, check that your server is allowed to reach a private address, and correct any other connection or authentication failure. Then send the session a message, since most failed connections are retried on each turn. If the tools still don't appear, start a new session.

**3. Tell the agent how to write unusual characters.** Under the `always_ask` permission policy, the server denies a `bash` call that contains invisible or control characters, and no prompt appears. The reason is that some of these characters can conceal text. Windows line endings are one likely origin, and pasted non-breaking spaces are another. An instruction such as the following addresses the problem:

```text
In bash commands, write invisible or control characters as escape sequences.
```